A model whose capabilities, by Anthropic's own account at the time, exceeded those of any model the company had ever made generally available reached Claude Code in version 2.1.170. Anthropic called it a Mythos-class model and said it had been made safe for general use. Access in Claude Code required updating to 2.1.170. The model was Claude Fable 5.